A game studio is retiring an old build server, and its tools programmer wants Claude Tag to stop sending a stored secret there while still sending it to the current servers. The `allowed_hosts` parameter of the Claude API's beta Update Bundle Credential endpoint (`POST /v1/organizations/claude_tag/bundles/{bundle_id}/credentials/{credential_id}`) handles this. It names the hosts to which a Bundle's credential is sent, and it is given as the whole list, so he sends every host that should remain and omits the retired one:

```json
{
  "allowed_hosts": ["builds.example.com", "*.assets.example.com"]
}
```

The list takes 1 to 100 entries. Each entry is either a hostname or `*.` followed by a domain. If a later change adds a host so that the credential matches requests it did not match before, that request must also include the secret.